# Test plan: requests that the Claude API should reject with a 400

A team that wraps the Claude API in its own client library wants negative tests, meaning requests built wrong on purpose. Each case below should end in HTTP 400 with error type `invalid_request_error`, and the wrapper must surface the error without retrying.

| # | API version | Fault in the request |
| --- | --- | --- |
| 1 | `2023-06-01` | `temperature` of 1.5, outside 0.0-1.0 |
| 2 | `2026-10-21` | any `temperature`, `top_p` or `top_k` |
| 3 | `2026-10-21` | a `document` block directly in an `assistant` message |
| 4 | `2026-10-21` | a `text` block with non-empty `citations` in a `user` message |
| 5 | either | `max_tokens` above the model's limit |
| 6 | either | `budget_tokens` equal to `max_tokens` in extended thinking |
| 7 | either | a tool definition with an invalid schema |

**Case 2** needs one run per parameter. The rejection applies to every model, so a value such as 0.5 fails too.

**Cases 3 and 4** depend on the role of the message. Keep the `document` block in an `assistant` turn and the cited `text` block in a `user` turn, or the test checks something else.

**Case 6** sits on the boundary: a thinking budget fails when it is equal to `max_tokens` or larger.

```json
{
  "max_tokens": 4000,
  "thinking": {"type": "enabled", "budget_tokens": 4000}
}
```

Choose the model for this case with care. Claude Opus 5.6, Claude Sonnet 5.6, Claude Opus 5.5, Claude Opus 5, Fable 5/5.1/5.2, Opus 4.8 and Opus 4.7 reject this `thinking` form with a 400 at any budget, which would make the test pass for the wrong reason.